**Q: When should I run my whole Claude eval suite, and is there a cheaper way to do it?**

Run the full suite, meaning all of your eval cases, whenever you change the prompt or the model. Send it through the Batch API on Claude Platform, which takes many requests at once and runs them for half the usual price for input and output tokens. You don't get answers immediately: you collect them later, usually within the hour. That delay suits a full suite run, since no one is waiting on it. A batch that isn't done within 24 hours expires, so check how many requests succeeded before scoring the results.